About 7 years, or exactly 2,555 days, appears twice in one lifecycle rule for customer-owned storage on Amazon S3, part of the Enterprise Frontier Safeguards beta. It is the time before a file expires, and it is also how long each earlier version remains, with that clock starting when the version stops being current. The rule covers Safety Case files other than summaries, with your team's responses among them.